Ten places hosted Anthropic's free workshops for small business owners: Indianapolis, San Jose, Baltimore, Salt Lake City, Birmingham, Baton Rouge, Hamilton Township (New Jersey), Dallas, Tulsa and Chicago. Each workshop lasted half a day. Anthropic's team ran them with Tenex, its build partner, during the six weeks that followed the launch of the Claude for Small Business plugin. Together these stops made up the Claude SMB Tour.